The IB Terminology Reference, part of the ib-check-deck skill in Anthropic's pitch-agent plugin (repository anthropics/financial-services), supplies investment banking (IB) wording for profit and cost. Its table maps "make more money" to "enhance profitability" or "drive margin expansion", and maps "cut costs" to "implement cost optimization" or "drive operational efficiencies". It also lists "support" or "facilitate" as replacements for "help with".